`CallToolResult` is the Model Context Protocol (MCP) type that holds the outcome of a tool call; in the MCP Python SDK (2.4.0 or higher) it is imported from `mcp_types`. Its content blocks are not the same as those of Anthropic's Messages API. An MCP client therefore converts each block to an Anthropic content block before returning the outcome to Claude in a `tool_result`. The Python "Build an MCP client" tutorial does this in a function named `tool_result_content`, which takes a `CallToolResult` and returns a list of dictionaries:

```python
{
    "type": "tool_result",
    "tool_use_id": tool_use.id,
    "content": tool_result_content(result),
    "is_error": bool(result.is_error),
}
```